**Voyage AI as embeddings provider (2024)**

Voyage AI was Anthropic's recommended embeddings provider, according to an evaluation answer in the Claude Cookbook guide "Retrieval augmented generation", published July 2, 2024 and based on the Claude documentation of that time. The answer described customized, domain-specific models, with finance and healthcare as examples, along with bespoke fine-tuned models for individual customers. The guide itself generates its embeddings through the `voyageai` Python library.